**Q: I'm new to message threads on the Claude API. One of my responses ended with `stop_reason: "refusal"`. Can I carry on from that response id with a different question?**

You shouldn't. After a refusal, stop continuing that thread. Message threads (a Messages API beta with the header `message-threads-2026-08-12`) keep the conversation on the server and are append-only, so a later request can't change the turn that caused the refusal.

Edit your own copy of the history instead: leave out the turn that led to the refusal, or rephrase it. Then send the full `messages`, `system` and `tools` with `"thread": {"type": "create"}` to begin a new thread. The SDK's thread helper does this automatically, while a loop you write yourself has to check `stop_reason` and handle it.